Nothing in the code of a library's book recommendation widget asks for reasoning. It ran on Claude Opus 4.8, and the maintainer wonders whether pointing it at Claude Opus 5 is a pure swap of the model name.

The unchanged PHP request means something different on the two models. On Claude Opus 4.8 and 4.7, leaving out the `thinking:` argument means no thinking. On Claude Opus 5, thinking is on by default: a request without the argument runs adaptive thinking, in which Claude decides when and how much to think, exactly as if it had sent `['type' => 'adaptive']`.

With the Anthropic PHP SDK, a `ThinkingBlock` precedes the text when thinking is present, so the widget should check each block's type:

```php
foreach ($message->content as $block) {
    if ($block->type === 'text') {
        echo $block->text;
    }
}
```